**Dropping recent turns from a threaded conversation**

How do you discard the last few exchanges of a Claude API message thread (beta, `message-threads-2026-08-12`) and carry on from before them? Forking the SDK helper is no help here: a fork always takes the conversation in full. The working route is a fresh helper. Get the existing helper's fields and conversation, remove the unwanted later entries from `messages`, and create a helper from what remains. Those fields and messages come from `thread.params`, which is `thread.Params` in C# and Go, `thread.params()` in Java and `$thread->params()` in PHP.